**Q: I downloaded the instrument-data-to-allotrope ZIP, but I can't find skills or any Add option in Claude.ai. Does that mean I can't install it?**

Not necessarily. The thing to check when skills or Add don't appear is code execution. Open Settings in Claude.ai, search for "Code execution", and make sure it's on. If you're on a Team or Enterprise plan, the step is different: contact your team admin.

Once skills and Add are visible, finish installing the lab instrument conversion skill by opening skills in Claude, selecting Add, choosing the upload option, and picking the `instrument-data-to-allotrope` ZIP file.